**Change approval record: first use of an S3 bucket for Sealed Safety Data**

*Change.* Select a new Amazon S3 bucket for one workspace in the Claude Console and save. This turns on customer-owned storage, a feature of the Enterprise Frontier Safeguards (EFS) beta, so the workspace's Sealed Safety Data goes to our own cloud account.

*Reversibility.* Saving counts as first use, as would creating a workspace with the bucket or a first successful attach request through the API. From then on, the bucket, its name, its key and its roles are tied to this Anthropic organization. We treat the tie as permanent and won't plan on another organization using any of them for customer-owned storage.

*Evidence submitted.*

| Requirement | Evidence |
|---|---|
| Access to EFS | The Programs page shows EFS with a **Configure** button |
| Organization Admin | Named; she got the setup file and connected the bucket |
| Cloud account | Dedicated, holds only this bucket, never used by another Anthropic organization for customer-owned storage |
| No deleting automation | Confirmed by the team that manages the account |
| Setup test | Passed in the **Connect storage** dialog |

*Reviewer notes.* The dedicated account follows Anthropic's recommendation; an account with other buckets would also have been permitted. The automation check matters because some test accounts run cleanup jobs, and deleting the bucket, the key or the roles makes the bucket stop working. The **Connect storage** dialog supplied the setup file as well as the test, and the passing result is what clears the bucket for use in a workspace.

*Decision.* Approved.